**I've got a huge pile of product descriptions to run through Claude, and nobody is waiting on the answers in real time. Is there a cheaper way than normal calls?**

Use the Batch API. It processes large volumes of requests asynchronously and charges 50 percent less for tokens. The discount covers both sides of the bill, input tokens and output tokens alike.

On Claude Sonnet 5.6, standard pricing is $2 per million input tokens and $10 per million output tokens. Through the Batch API, the same model costs $1 and $5.

Prompt caching multipliers stack with the batch discount. Fast mode, the premium option for quicker output, isn't available with the Batch API.